Claude Marketplace serves sellers as well as buyers, according to Anthropic's September 23, 2026 article. For sellers like Snowflake and Vercel, Anthropic describes it as a way to reach customers who already build on Claude. It also lets these sellers offer customers with an Anthropic commitment a faster way to buy. Using a commitment toward partners was in limited preview at that date.